A freelance landscape designer has written up a planting plan in Claude and wants a homeowner to read it before their meeting. The homeowner has never used Claude and has no wish to sign up for anything just to look over one document.

A change Anthropic announced in the Claude changelog on Dec 14, 2026, under the Artifacts feature, covers this case. Most new Claude Docs shared with the setting Anyone with the link now open for people who don't have a Claude account. Someone outside the designer's organization can therefore read the doc without creating an account first.

Anthropic's wording has two limits: it says "most" docs, and it says "new" ones. For a new doc of this kind, the designer shares it with Anyone with the link and sends the homeowner the link.